**Q: My test box is a tiny VM, and it chokes when Claude launches several shell commands together. I assumed parallel tool calls were baked in and untouchable. True?**

No, you can steer them with a prompt. Claude's latest models run independent tool calls in parallel without being asked, and parallel bash commands can indeed bottleneck system performance, which matches what you're seeing. To reduce parallel execution, add an instruction like this one:

```text
Execute operations sequentially with brief pauses between each step to ensure stability.
```

That sentence asks Claude to work through its operations one after another and to leave a short gap between steps. The same steerability works in the other direction: a prompt asking for parallel calls can raise the success rate to about 100 percent.